`nda-review`, in the commercial-legal plugin of Anthropic's claude-for-legal repository, runs a scope check before reviewing NDA-specific provisions. Any NDA containing obligations beyond confidentiality is automatically YELLOW, the rating that calls for a lawyer's eyes, regardless of the NDA-term analysis. Claude flags the non-NDA provisions with a message ending "It's more than an NDA. Route for attorney review." The skill also tells Claude not to silently push a services agreement, term sheet or covenant package labeled "NDA" through NDA triage.